**Four oddities with one possible cause**

Your output token limit is partly used by thinking that never came back. Thinking blocks cease for the rest of the response. Tool result clearing stays idle until the next request, and compaction at a token threshold does too. Any of these can occur in a Claude API request after one event: a call to a `strict: true` tool that didn't match its schema or that named a client tool not in the request.